**Python snippet for checking an end customer's ZDR approval?**

*Question:* I have the user profile ID. Using the Anthropic Python SDK. What do I call?

*Answer:* Create a client, retrieve the user profile by ID, and read its `programs` attribute:

```python
client = anthropic.Anthropic()

profile = client.user_profiles.retrieve(profile_id)

print(profile.programs)
```

Here `profile_id` is the ID of the user profile you created for the end customer, meaning the customer of yours who applied to Anthropic for zero data retention (ZDR). Within `profile.programs`, find the status of the data retention exemption; `active` means Anthropic approved them. Use `client.user_profiles.retrieve` rather than the list call, which doesn't return the status, and send no beta whose name starts with `user-profiles-`, since some leave the status out.